A reliability reviewer asks what happens if the dispatcher crashes in the moment between giving a pod its work and telling the queue that the work was taken.

`cma-dispatcher` in anthropics/anthropic-cli orders these steps deliberately. First the sandbox pod collects the work item through `GET /work-item`. Next the dispatcher records the handoff, meaning the pod's UID and its worker's restart count, on the session's claim. Because the record follows the collection, a claim never shows a handoff that did not take. The ack to the queue waits for that record.

The order matters because an acked item never comes again. If the dispatcher acked first and then restarted with the claim unrecorded, it would judge the pod holding the session token stale and suspend it mid-turn.